**Q: Strip thinking myself or send `drop_block`: which saves more reasoning after compaction?**

Neither one saves more. On Claude API models with preserved thinking, such as Claude Fable 5.1, a `thinking` block stays valid only while the conversation before it matches what produced it. If your compaction scheme breaks that match for the turns it retains, their reasoning is gone whether you remove the blocks in your own code or let `drop_block` have the API discard them. The difference is in the mechanics. Stripping is explicit, and it should be deterministic and recorded. `drop_block` is one field on the request. Every request that carries that field is opted into enforcement, so in production code it also costs reasoning in any conversation that other unfixed history edits break.